**Trace collector needs auth. Where do its headers go for the Claude Office add-in?**

They go in the `otlp_headers` manifest key, which supplies authentication headers for the OpenTelemetry collector named in `otlp_endpoint`. The format matches the standard `OTEL_EXPORTER_OTLP_HEADERS` variable, a comma-separated list of pairs:

```
key1=value1,key2=value2
```

URL-encode the value in the manifest. The `build-manifest.mjs` script in the `claude-for-msft-365-install` plugin counts `otlp_headers` among the sensitive settings, so it places the key after the `#` in the taskpane URL rather than among the query parameters.